Comparing plant nurseries side by side means opening a fresh tab for each one. A garden-design assistant on `claude-sonnet-5` does so, adds a friendly confirmation sentence to the reply, and has its next request refused.

The Claude API's browser use tool (`browser_toolset_20260801`) renders successful `new_tab`, `switch_tab`, `close_tab` and `list_tabs` results from the `browser_state` block, the application's structured tab report. Their `content` must be exactly one such block, with no text beside it. A `new_tab` result also needs exactly one `tab_opened` that matches the active tab:

```json
"content": [
  {
    "type": "browser_state",
    "tabs": [
      { "tab_id": "tab-1", "title": "Documentation", "url": "https://example.com/docs" },
      { "tab_id": "tab-2", "title": "Pricing", "url": "https://example.com/pricing", "active": true }
    ],
    "state_changes": [{ "type": "tab_opened", "tab_id": "tab-2" }]
  }
]
```

Any other shape yields an `invalid_request_error`. Failed tab calls differ: they return error text and no block.